**Which `anthropic-beta` value goes with self-hosted workers for Claude Managed Agents, and is it different on AWS?**

Use `managed-agents-2026-04-01`. That is the beta header for self-hosted sandbox workers, the processes you run on your own hosts to claim Managed Agents sessions and execute their tool calls.

The feature is in beta on two platforms, the Claude API and Claude Platform on AWS, under that one header value. It has not reached general availability on either, so a team that builds on the Claude API and a team that builds on Claude Platform on AWS are both working with a beta release. Supported models include `claude-opus-5-6`, `claude-sonnet-5-6` and `claude-haiku-5-5`.